If an agent on Claude Opus 4.1 or earlier reverts file changes through the text editor tool's undo command, that path has to go before the agent runs on Claude Fable 5.2: remove the code that uses `undo_edit`. The same migration moves the text editor tool, the code execution tool and the computer use tool to their latest versions. In the updated tool declaration, give the text editor this name:

```text
str_replace_based_edit_tool
```